Every Friday, a project coordinator named Tunde emails team leads asking how much they used the new AI tool. Replies come late, the figures are guesses, and he spends hours pasting them into a spreadsheet.

The remedy in Anthropic's Enterprise AI Transformation Guide is to implement automated data collection wherever possible when measuring an AI pilot's impact and adoption. The guide gives two reasons: automation ensures measurement accuracy, and it reduces the burden of manual reporting. It adds a hint that "this is a great use case for AI." In practice, the guide pairs this advice with usage analytics that track each AI interaction, including time spent, features accessed, tasks completed and error rates encountered. Tunde's guessed figures would give way to recorded ones.